**Q: I'm setting up OAuth for a Zoom app with the Zoom plugin for Claude. Is there a place in the plugin where I can look up which scope unlocks which API?**

Yes. The Zoom plugin, found at `partner-built/zoom-plugin` in Anthropic's knowledge-work-plugins GitHub repository, ships a reference for Zoom's classic OAuth scopes at `skills/oauth/references/classic-scopes.md`. The file names Zoom's developer docs (https://developers.zoom.us/docs/integrations/oauth-scopes/) as its origin. Scopes are grouped by category, and an entry gives the scope name, a short description and the APIs associated with it. The categories include Zoom User, Zoom Video Management, ZoomCommerce and ZoomVirtualAgent. For example, under Zoom User, `division:read:admin` is described as "View divisions" and is mapped to List divisions, Get a division and List division members.